**Plugin code can alter graded files**

A Claude Code plugin's hooks and MCP servers execute outside the sandbox that confines the agent being tested. From there they could change the files that graders, the pass/fail checks attached to each test case, rely on. For this reason, when any portion of a plugin comes from another author, or when its real MCP servers are started, regard the numbers from `claude plugin eval` (available since v2.1.269) as advisory only.